`managed.policies` in a Claude apps gateway's `gateway.yaml` can hold an entry that sets Claude Desktop keys for one identity provider group alongside that group's `cli` settings. Here `match` selects the `eng-contractors` group, `cli` carries Claude Code's model settings, and `desktop` carries three Claude Desktop keys written as flat names:

```yaml
managed:
  policies:
    - match: { groups: [eng-contractors] }
      cli:
        availableModels: [claude-sonnet-4-6]
        enforceAvailableModels: true
      desktop:
        isLocalDevMcpEnabled: false
        disableAutoUpdates: true
        banner: { enabled: true, text: "Contractor build: internal use only" }
```